**Q: Anthropic's Europe agents webinar: any real customer material?**

Yes. "Building with Claude in Europe: Agent Fundamentals", an on-demand webinar from Anthropic and Mesh-AI about building production-ready AI agents with Claude, shares insights from customer deployments across Europe. Those insights cover three areas: deployment patterns, regulatory considerations and measurable outcomes. A viewer who wants to hear about real-world agent deployments at European customers, including the regulatory side and the results that could be measured, will find these subjects listed among what the webinar teaches.